**A WorktreeCreate hook replaces the default git behavior**

Configuring a WorktreeCreate hook changes how Claude Code builds an isolated working copy. Without the hook, Claude Code uses `git worktree`. With it, the hook takes over from that default, which makes it possible to use another version control system such as SVN, Perforce, or Mercurial. The replacement has a side effect: the CLI no longer processes `.worktreeinclude`. Any local configuration files that the new worktree needs, such as `.env`, have to be copied by the hook script itself.